A technical writer at a home-energy monitoring company is documenting the pop-up shown before a security sign-off is deleted, and her two test cases give different text.

On the Security posture page in claude.ai, when a comment could not be loaded, the confirmation for clearing an attestation normally adds "Clearing also deletes any comment that couldn't be loaded."

Her second case is the exception. It has the value Accepted risk or Failed, sits on an automatic control, and carries a note that it is not in effect because the control's check passes. There the confirmation is the same whichever refusal message appeared. It states that any comment saved with the attestation will be deleted and that clearing cannot be undone, without the sentence above. For an accepted risk, the word is "reason" instead of "comment."